Before adding automatic conversation summaries to a Claude Messages API application, four status points are worth knowing. The capability is still a beta. Only select models have it. HIPAA eligibility does not cover it. Zero data retention does, though restrictions apply to Covered Models; results are returned and round-tripped statelessly through the API response. The capability described is threshold compaction, and Messages API requests that use it need the beta header `compact-2026-01-12`.